**Q: Every team has those tickets that sit in the backlog forever. Did Claude Code help Classmethod clear any of theirs, and which ones?**

It did. Anthropic's customer story on Classmethod, a Japanese cloud integrator, says that long-standing backlog items "finally became reality" once the team was working with Claude Code. Three examples are named. The first is rich admin dashboards. The second is Grafana MCP chat applications, where MCP stands for Model Context Protocol. The third is dark mode implementations. The story mentions them while describing how Classmethod achieved multi-service development with small teams, after a period when project requirements had been outgrowing available developer hours.